A reviewer looking at a pull request for a Java airline crew-roster explainer notices open-ended version numbers on the Anthropic dependencies. The service calls Claude Opus 4.6 on Amazon Bedrock's `bedrock-runtime` endpoint, and the reviewer asks what the build should declare.

Two `com.anthropic` artifacts belong in it, `anthropic-java` and `anthropic-java-bedrock`, each held to version 2.x. In Gradle:

```groovy
implementation("com.anthropic:anthropic-java:2.+")
implementation("com.anthropic:anthropic-java-bedrock:2.+")
```

Maven expresses the same limit as `<version>[2.0.0,3.0.0)</version>` on both dependencies.

The restriction keeps the build on the last major version before API version `2026-10-21`. The latest Anthropic SDK sends that version by default, and Claude models numbered 4.6 or lower don't support it on Bedrock, so requests can fail with a 400 error. Should the team run Anthropic's example that lists available models, the build also needs `software.amazon.awssdk:bedrock`, AWS's Bedrock client.